**The terminal bell in Claude Code's screen reader mode**

The terminal bell is how Claude Code signals that it needs your attention in screen reader mode, its opt-in plain-text interface. It rings in three cases:

* Claude finishes a reply.
* A prompt or dialog, such as a permission prompt, needs your answer.
* A tool that ran longer than 5 seconds finishes.

The sound is your terminal's standard alert. To silence it, change the bell setting in the terminal application.